An engineering manager, Aisha, must estimate the effort of wrapping all of Zoom's calendar features in an internal library. She needs to know how big the job is and where most of the work sits.

The Zoom plugin for Claude, in the anthropics/knowledge-work-plugins repository, counts it in its inventory of the Zoom Calendar API: 28 endpoint operations across 16 path templates and 7 tags. An operation is one HTTP method on one path, so a single path template can carry several operations. Tags are the groups the operations are sorted into:

| Tag | Operations |
|---|---|
| acl | 5 |
| calendar list | 5 |
| calendars | 4 |
| colors | 1 |
| events | 9 |
| freebusy | 1 |
| settings | 3 |

Events is the largest group, with 9 of the 28 operations, so Aisha budgets the most time there. Colors and freebusy have one operation each.